# From chat to agentic work: the role of skills

Claude Academy's AI Fluency for Scientists (beta) course draws a line between two ways of working with an AI. In a chat, the person directs each step. The consequence is that time is saved only while that person is present. Working agentically means something larger: handing over a whole workflow, and knowing whether the result that comes back can be trusted.

The course lists this handoff, including the test of the result, among three abilities it teaches. The other two are getting help with the analysis of sensitive data while keeping the data unshared, and asking for answers that can be checked because their code, assumptions and sources are visible.

One tool for the handoff is the skill. A skill consists of written instructions, and Claude opens them when a job matches. The agentic part of the course aims to leave each learner with a tested skill that does part of their work the way they would do it, along with an agent that reports on their field every week.

The word "tested" matters because the first draft of a skill is seldom right. The course teaches a short improvement cycle:

1. Run the skill.
2. Judge the output yourself and improve it.
3. Show Claude the better version.
4. Ask Claude what it would change in the skill's instructions.

In this cycle the scientist supplies the standard by producing the better output, and Claude is asked to propose the instruction changes that would reach that standard more reliably.